**Where to fix `the server offers no sign-in form this sender can use`**

`the server offers no sign-in form this sender can use` is a mail error from a self-hosted Claude Managed Agents server, shown in its log and by `check-mail`. It points at the sign-in methods of the mail server, so the change is made there: turn on `PLAIN` sign-in or `LOGIN` sign-in. One of the two is enough. Restart the Managed Agents server after the change.